**Q: A teammate insists on leaving `get_weather` active in our `tools` array even though our real tools arrive later through system messages. Superstition?**

Your teammate is protecting the prompt cache. On the Claude Messages API, the `inline-tools-2026-09-15` beta lets a `tool_addition` block in a `role: "system"` message define a tool by value, meaning with its full definition. As long as `tools` contains at least one non-deferred tool, one not marked `defer_loading: true`, a tool defined later that way doesn't change the start of the rendered prompt. With no such tool in the array, the first by-value definition costs one full cache miss.

Nothing is special about `get_weather` itself; any non-deferred tool does the job. A tool search tool also counts as non-deferred, so if you already declare one, the condition is met. This holds on models that support mid-conversation system messages, including `claude-opus-5-6`.